### Looking in the prompting guide for the claude.ai system prompt

**Question.** So I went through the Claude Sonnet 5.5 prompting guide link hoping to see the actual text the model runs with in the Claude apps. Am I in the wrong area of the docs entirely?

**Answer.** Yes, it's kept with the release notes. Claude Platform's release notes have a system-prompts area, and the entry for Claude Sonnet 5.5 is at https://platform.claude.com/docs/en/release-notes/system-prompts/claude-sonnet-5-5. That page shows the system prompt Claude Sonnet 5.5 uses on claude.ai and the Claude apps. The "Prompting Claude Sonnet 5.5" guide serves a different purpose: it describes behavioral differences and prompting patterns specific to Claude Sonnet 5.5.